**How does a Claude Managed Agents agent learn which arguments my custom tool takes, and which are mandatory?**

From the tool's `input_schema`, which is JSON Schema. A custom tool entry in the agent's `tools` list declares `"type": "custom"`, a `name`, a `description` and that schema. Arguments are described under `properties`, and mandatory ones are named in `required`. Here is a Python entry for a test runner that takes one required string:

```python
{
    "type": "custom",
    "name": "run_tests",
    "description": "Run the test suite",
    "input_schema": {
        "type": "object",
        "properties": {
            "test_path": {"type": "string", "description": "Path to test file"}
        },
        "required": ["test_path"],
    },
    "permission_policy": {"type": "auto"},
}
```

Include it in `tools` when calling `client.beta.agents.create`. The `auto` policy shown means a call can pause for your approval.